**Q: I'm writing a parser before I've made a single call. What keys sit at the top of the JSON when a flagged message is retrieved successfully?**

A 200 response from Get Review Item (`GET /v1/compliance/review/items/{item_id}`, beta Compliance API of the Claude API) is one JSON object with `"type": "compliance_review_item"`. Its other top-level fields are `actor`, `content_expires_at`, `created_at`, `details`, `item_id`, `organization_id`, `read_reason`, `user_profile_id` and `workspace_id`.

Allow null for `actor`, `user_profile_id` and `workspace_id`. New types can appear in `actor`, `details` and `read_reason`, so accept a `type` you don't know. `content_expires_at` is the time by which to read the item and save any copy you need, and the item can stop being readable sooner.